To learn which GitHub organization and repository an integration was attached to when it was enabled or disabled, read the matching record from the Compliance API endpoint `GET /v1/compliance/activities`. The names are given only when known, so either one may be absent or null. On both `claude_github_integration_created` (enabled) and `claude_github_integration_deleted` (disabled), the GitHub organization's name is in `organization_name` and the repository's name is in `repository_name`.